**Duplicate agent after my first `ant apply`.** *I made the original with `ant beta:agents create`, then wrote a file with the same name and model. Shouldn't it match them up?*

It doesn't match on name or contents. `ant apply` manages only the Claude API resources recorded in its lockfile, `claude-lock.json`, and it can't adopt one created with `ant beta:agents create` or in the Claude Console. A file describing an existing agent therefore produces a second agent.

One route does update existing resources. If you download your agent from the Console with **Export as code**, the download comes with its own `claude-lock.json`. Applying that download updates the resources you built in the Console instead of creating copies.